**A parser breaks after a header upgrade**

Picture response-handling code that always took the first block of a Messages API reply. The team moves its beta MCP connector header from `mcp-client-2025-11-20` to `mcp-client-2026-09-15` (or `mcp-client-2026-11-21`), and the first block is now sometimes an `mcp_tool_listing`, the list of tools that a remote Model Context Protocol server returned. There can be several, one per server asked. Position says little about what a block holds, so the fix is to stop indexing and examine each block's `type` field.